Nicole Judson, Influencer Marketing Manager at Miro, managed nearly 90 influencers across three events in Miro's global event series. Her goal was to have all influencer content live within 48 hours. Explaining to Anthropic what led her to Claude Cowork, she identified a specific bottleneck: small errors multiplied across creators in a compressed timeline, none needing creative judgment. Her examples were capitalizing "Sidekicks" and naming the event "Canvas 26" rather than "2026 Miro Canvas."